You can enable Claude Code's Bash sandbox in auto-allow mode, which cuts down permission prompts during local work, without using the interactive `/sandbox` command. A settings file can do it, and it takes two keys rather than one. Give `sandbox.enabled` the value `true`, and do the same for `sandbox.autoAllowBashIfSandboxed`. This applies on macOS, Linux, and WSL2, where the built-in sandbox runs. Auto-allow doesn't remove every prompt.